**Q: My Anthropic telemetry destination reports `invalid address`. What does that mean, and what other messages might I run into?**

The message `invalid address` covers two situations: a hostname that doesn't exist, and an address that isn't publicly routable. The text is identical in both cases, so check for both.

It appears in `last_error`, the field under `items.delivery_health.traces` in the Anthropic Terraform provider's `anthropic_telemetry_destinations` data source that describes the most recent failed delivery. Other example messages are `temporary DNS failure`, `TLS failure`, `timeout`, `connection failure`, `HTTP error (status 503)` and `redirect (status 301)`.